**`requires_action` as a stop reason: is that a failure I should retry?**

*It showed up on a `session.status_idle` event from Claude Managed Agents, and my monitoring flagged it red.*

It's a request for input. In Claude Managed Agents (beta), `stop_reason.type` of `requires_action` means the session has nothing else to do and tool calls are still waiting on you.

Look at `stop_reason.event_ids`, which lists those calls. Two kinds can appear: calls that need a `user.tool_confirmation` (their tool-use event has `evaluated_permission` of `"ask"`) and custom tool calls that need a custom tool result from your application. Check each one, because confirming a call that isn't `ask` returns a 400 error.

To be notified when a session pauses for input, subscribe to webhooks. With async tools, this idle event might never come.